A credit analyst has been handed a borrower list that mixes American companies with firms that report abroad. She needs regulatory filings for both groups, management's own words and a long run of financial history, and she wonders whether one addition to Claude could cover all of it.

Bigdata.com's Claude marketplace listing describes content of each kind. According to the listing, Bigdata.com includes 10-K, 10-Q and 8-K filings plus filings from 50+ countries, which speaks to the mix of domestic and foreign names. It also lists earnings call transcripts, broker research, 30+ years of fundamentals, and sentiment signals. She can therefore look to the transcripts for what management said and to the fundamentals for the historical numbers. The listing gives the country count as 50+ without naming the countries.